A consulting firm wants to bill each client engagement for the Claude usage in its claude.ai project. The developer adds a per-project breakdown to the cost report, tests it with the firm's Claude Console credentials, and receives a `400` error.

In the Usage and Cost Analytics API, which is in beta, project breakdowns are restricted. Grouping or filtering by `claude_project_id` or by project tags returns `400` unless the caller is a Claude Enterprise organization with access to project tags. Keys belonging to a parent organization follow separate rules. The project tag rules also govern requests that include chat and session tags.

The report therefore has to run against a Claude Enterprise organization that has project tag access, using a key with the `read:analytics` scope. The request to `GET /v1/organizations/analytics/cost` then adds:

```text
group_by[]=claude_project_id
```